**Q: What's the practical line between `xhigh` and `max` on Claude Fable 5.2? I have an overnight refactoring agent and a benchmark suite.**

Those two workloads happen to fall on opposite sides of it. Both values are levels of the effort parameter, which controls thinking depth, and both sit above the API default of `high`.

On Claude Fable 5.2, `xhigh` is meant for your hardest long-running coding and agentic work, on the condition that you've measured a gain. Run the refactoring agent at `high` and at `xhigh`, and step up only if the results improve. `max` is reserved for measuring the model's ceiling and for the rare task where time and tokens don't matter. If the benchmark's purpose is to find out the best Claude Fable 5.2 can do, `max` fits it.